# Tutorial: turning a local session transcript into plain text with Python

This walkthrough formats messages already fetched from the Compliance API's local session messages endpoint, which serves Claude Enterprise organizations the transcripts of sessions run on users' machines. Every message has a `role` (`user` or `assistant`), a `model`, a `provenance` and a `content` array.

```python
import json

def render(messages):
    for m in messages:  # returned order
        prov = m["provenance"]
        if prov and prov["type"] == "content_unavailable":
            yield f"{m['role']}: [unavailable: {prov.get('reason')}]"
            continue
        for b in m["content"]:
            if b["type"] == "text":
                yield f"{m['role']}: {b['text']}"
            elif b["type"] == "tool_use":
                args = b["input"] if b["truncated"] else json.loads(b["input"])
                yield f"call {b['name']} ({b['id']}): {args}"
            elif b["type"] == "tool_result":
                out = "\n".join(e["text"] for e in b["content"])
                yield f"result {b['tool_use_id']} error={b['is_error']}: {out}"
```

**No sorting.** All messages rebuilt from one inference call carry that call's timestamp, so ordering by `created_at` can scramble neighbors.

**A line for empty messages.** A `content_unavailable` message has an empty `content` array but still marks a turn. Printing the reason verbatim (`not_captured`, `client_aborted`, `retention_elapsed`, `oversize`, the reserved `cmek_key_revoked`) also tolerates new reasons, and unfamiliar `provenance` types fall through to normal rendering.

**Three branches.** Blocks are `text`, `tool_use` or `tool_result`. Any other block type arrives as a `[<block type> content not shown]` placeholder.

**Guarded parsing.** `input` is a JSON-encoded string, and a cut one is invalid JSON, so the code prints it raw. Refetching with a larger `tool_use_input_max_bytes` recovers more.

**What `truncated` signals.** It is `true` on tool blocks cut by a byte cap, on `text` blocks at the fixed cap of about 1 MiB, and on the bracketed note that opens marker and client-asserted messages.